An auto-parts distributor set up its link between Claude and the catalog servers long ago and never upgraded it. After a key leak, the cleanup reaches the step of checking the link for changes, and the developer starts listing certificates to remove.

The install's release number matters here. This is a research preview MCP tunnel in Claude Enterprise whose page shows a **Beta token**, and the same rule holds when the page says "Use connect tokens for this tunnel." If such a tunnel has to be checked and it runs a release before 3.0.0, the distributor asks its Anthropic account team for the check. Until then, it revokes no certificate.

The other leak steps still apply. For a possibly exposed Tunnels API key, an Owner revokes each active key with **Manage keys** under **Tunnels API**, rotates each Beta token, and contacts the account team.